**Q: Before I open my first pull request against anthropic-sdk-rust, which smaller Rust habits, like macros, doc examples and conversions, get flagged?**

The rules for hand-written code in the repository's REVIEW.md, the review instructions for the Anthropic SDK for Rust, report these as Important:

- Code outside a feature that names what the feature brings.
- A doc block marked `ignore`.
- A helper that a `match`, a standard trait or a generated method already covers.
- A `From` that can fail, or that drops data without saying so.
- A new `macro_rules!` in `src`.
- An error type with a variant that the function cannot return.

Important is the label that the file applies to these findings as well as to functional bugs.